**Can I stop the MCP Inspector from checking for an OS keychain and just tell it where to keep credentials?**

Yes, with `MCP_INSPECTOR_SECRET_STORE`. The secret store is where the MCP Inspector keeps credentials such as OAuth tokens and client secrets, and without this variable the Inspector probes for an OS keychain first. Setting it to `keyring`, `file` or `memory` selects that store outright and skips the probe. Case does not matter, so `FILE` works too.

```bash
MCP_INSPECTOR_SECRET_STORE=file mcp-inspector --tui
```

Every client reads the variable: web, CLI, TUI and `mcpdo`, the experimental connection client. An empty value is treated as unset. Anything else, such as `keychain`, is ignored with a warning.